A rotation student wants a two-dimensional plot of cell groups, colored by cluster and by sample, built from gene expression and chromatin accessibility together. In the bio-research plugin's scvi-tools skill, the MultiVI reference's `analyze_multiome` pipeline prepares this once training is done. It stores the latent representation, the model's joint embedding of both modalities, and clusters on it:

```python
mdata.obsm["X_MultiVI"] = model.get_latent_representation()

sc.pp.neighbors(mdata, use_rep="X_MultiVI")
sc.tl.umap(mdata)
sc.tl.leiden(mdata)
```

Neighbors are computed from `X_MultiVI`, followed by a UMAP layout and Leiden clustering. The usage example treats the `sample` column as the batch and draws the plot the student is after:

```python
mdata, model = analyze_multiome(
    adata_rna,
    adata_atac,
    batch_key="sample"
)

sc.pl.umap(mdata, color=['leiden', 'sample'])
```